Rosa runs a small software consultancy and is filling in her team's training log for the year. One of her engineers mentioned watching talks from an Anthropic developer gathering in California, and the log asks for the event's name, date and location. She remembers only that it happened in spring.

The entry she needs is Code with Claude San Francisco, an Anthropic event held on May 6, 2026, in San Francisco, CA. In the date column she writes May 6, 2026, and in the location column San Francisco, CA. She can confirm both on the event page at claude.com/code-with-claude/san-francisco, which carries the title "Code with Claude San Francisco — May 6, 2026". That page now treats the event as finished, with the line "That's a wrap on SF."